A fundraiser at a food bank mailed two versions of an appeal letter, and one brought in more gifts. He wants a step-by-step way to decide whether that gap counts as evidence. The statistical-analysis skill in Anthropic's Data Analyst plugin lays out a five-step hypothesis testing framework for Claude. Step one states the null hypothesis, H0: there is no difference between the letters. This is the default assumption. Step two states the alternative hypothesis, H1: there is a difference. Step three chooses a significance level, called alpha, which is typically 0.05 and corresponds to a 5% chance of a false positive. Step four computes a test statistic and a p-value from the data. Step five interprets the result: if p < alpha, H0 is rejected, and that is taken as evidence of a real difference between the two letters.